**Q: I sent a partial turn back to Claude with Resumable Messages enabled and no token, and got `resumption_token_required`. What triggers that?**

Look at how your request ends. With Resumable Messages (beta on the Claude Platform), this 400 error appears when the request has no token and `messages` ends in a server tool call, a server tool result, or an incomplete `thinking` block. It also appears on a message thread, when a continue request from a paused response has no token and empty `messages`.

In both situations, send the resumption token if you have it. If you have none, continue without one: retry an earlier resuming request, start the turn again, or prepare the turn and add a `user` message.